The #office-chatter channel at a design agency is busy all day, and Claude keeps volunteering answers to passing questions about printers and lunch orders. The office manager notices it eats a large share of the budget and is about to cut its cap.

A better first move is to change when Claude joins in. With Claude Tag, Claude's Slack teammate on Team and Enterprise plans, a channel where it follows every message costs more than a mention-only channel because it starts more working sessions on its own. Reading the channel itself isn't billed.

Where volume is high and value low, set **How Claude participates** to **Only when @-mentioned** before touching the spend limit. Members can ask Claude Tag in the channel or, if they're in the Claude organization, use the Configure page, unless **Channel member edits** is **Block**. The setting is guidance; the spend limit is the enforced control.